**Staying on the question when a debate opponent derails it**

An opponent may answer evidence with a compelling anecdote, draw a false equivalency or move the goalposts. To prepare, a person can ask Claude to act out the move, for example by replying to their evidence with an emotional story, and then to demonstrate how to acknowledge it and return to the actual question without seeming cold, defensive or dismissive. Claude provides this practice by simulating rhetorical tactics.